Kwame's team at a streaming company reaches Claude through its Amazon account. He copied a colleague's agent lookup command that points at `api.anthropic.com` with an API key, but all he has are AWS credentials.

On Claude Platform on AWS, the beta Managed Agents endpoint Get Agent is called at a regional host and signed with SigV4, the AWS request-signing scheme that curl applies through `--aws-sigv4`:

```bash
curl https://aws-external-anthropic.$AWS_REGION.api.aws/v1/agents/$AGENT_ID \
    -H 'anthropic-version: 2026-10-21' \
    -H 'anthropic-beta: managed-agents-2026-04-01' \
    --aws-sigv4 "aws:amz:$AWS_REGION:aws-external-anthropic" \
    --user "$AWS_ACCESS_KEY_ID:$AWS_SECRET_ACCESS_KEY" \
    -H "x-amz-security-token: $AWS_SESSION_TOKEN" \
    -H "anthropic-workspace-id: $ANTHROPIC_AWS_WORKSPACE_ID"
```

The region appears twice, in the hostname and in the signing string. The access key ID and secret key go in `--user`, separated by a colon. The session token travels in `x-amz-security-token`, and the workspace ID is sent in the `anthropic-workspace-id` header.